For onboarding, the lead on a public-library reference assistant writes a short quiz about the team's Claude Platform setup, which uses its own encryption key. One question needs concrete examples: what sort of material could Anthropic keep outside that key?

With customer-managed encryption keys (CMEK), Anthropic may preserve specific records under Anthropic-managed encryption in narrow cases, and two of them come with named examples. For retention that the law requires, the example is material reported to NCMEC under 18 U.S.C. § 2258A. For exigent risk of serious harm, the examples are CBRNE weapons development, offensive cyberattacks, and imminent threats of violence. The quiz can ask new hires to match each example to its category. The answer key should add the third case, which is a violation of Section D.4 of Anthropic's Commercial Terms of Service or equivalent terms in another applicable agreement.